A team lead who rarely uses a terminal is reviewing a colleague's agent. She wants to see how the agent arranged the notes it kept between conversations and when those notes changed, ideally on a screen she can click through.

The Console at platform.claude.com shows both for a Claude Managed Agents memory store, the persistent filesystem-like store that an agent reads and writes across sessions. She opens Memory Stores and selects the store, and from there she can browse its file tree and its edit timeline.

In Anthropic's "Agents that remember" workshop, the path is **Memory Stores → `cwc-memory`**, since `cwc-memory` is the store created for the exercise. The workshop offers this view as the Console route for its debugging step, alongside the CLI commands `ant beta:memory-stores:memories list` and `ant beta:memory-stores:memory-versions list`.